# Choosing a template: release, accord, waiver, estoppel or exhaustion

The claim-chart skill in Anthropic's claude-for-legal repository (litigation-legal plugin) supplies baseline element lists for affirmative defenses. The questions below sort five of them by the facts that each list asks about.

**Does the defense rest on a release agreement?** The release template has four elements. The agreement must be valid, cover the claims at issue, generally be supported by consideration, and be executed by a party with authority.

**Was a disputed claim settled by a tender that was accepted?** Accord and satisfaction fits. It requires a bona fide dispute over an unliquidated or disputed claim, an agreement to settle that dispute, tender of performance in full satisfaction, and acceptance of the tender. The baseline comes from UCC § 3-311 for negotiable instruments and from common law otherwise, so the choice of authority depends on whether a negotiable instrument is involved.

**Did a party give up a right that it knew it had?** Waiver needs only two showings: a known right existed, and it was relinquished voluntarily, meaning intentionally and with knowledge.

**Does the argument depend on reliance?** Equitable estoppel has four elements. As the template words them, they are the defendant's conduct or representation, the plaintiff's reliance on it, a detrimental change in the plaintiff's position, and injustice if estoppel is not applied.

**Was a required administrative process left unfinished?** The template for failure to exhaust administrative remedies applies. A statute or regulation must require exhaustion, the plaintiff must not have completed the required process, and no recognized exception, such as futility or irreparable harm, may apply.

Each list is a starting point that the user confirms against the jurisdiction's pattern instruction or statute before mapping.